**From research to memo: the sequence in termination-review**

This timeline follows the research and output stages of `/termination-review`, a skill in the employment-legal plugin of Anthropic's claude-for-legal repository.

**Before the plan is finalized.** Step 3 instructs Claude to research the employee's jurisdiction on four points: when final pay is due, whether accrued paid time off (PTO) must be paid out, which notices termination requires, and whether mass-layoff or plant-closing notices apply. Primary sources are cited and their currency verified.

**If a query comes back nearly empty.** A search in the configured legal research tool that yields few or no results for a final-pay, PTO, notice or WARN rule halts the work under the "No silent supplement" rule. Claude reports what was found and asks the user to pick among broadening the query, trying another research tool, searching the web with `[web search — verify]` tags, or stopping to flag the point for attorney verification. Web search and model knowledge are not used to fill the gap unasked, because accepting lower-confidence sources is a lawyer's decision.

**Just before the memo is emitted.** A pre-flight check establishes whether Westlaw, CourtListener or a firm-configured research MCP is reachable. When none returned results or none is configured, the reviewer note's **Sources:** line says so. No separate banner goes above the memo, and inline `[model knowledge — verify]` tags are kept.

**When the memo is written.** Seed termination memos referenced in the plugin config set the format. Without them, the default template starts with the work-product header and moves through the bottom line, high-risk flags with escalation, jurisdiction requirements, severance and release, and documentation. It closes with a Go / No-go call (Clear to proceed, Proceed with changes below, or Hold — escalation pending) and a checklist for term day.